To prevent Claude from calling any tool in a Claude API request, set the `tool_choice` parameter to the type `none`:

```json
{
  "tool_choice": {"type": "none"}
}
```

Letting Claude judge for itself whether a tool is needed takes no setting, since that is the default behavior. Written out explicitly, the default is `{"type": "auto"}` on the same parameter, and under it a tool call is possible but not guaranteed.